# Cross-language reference: setting the project and workspace explicitly

A codebase that calls Claude Models on Google Cloud (Anthropic managed) from several languages meets the same two settings under different names. The project is your Google Cloud project ID. The workspace ID, which starts with `wrkspc_`, identifies a workspace in your Anthropic organization. The SDK client is in beta.

| Language or tool | Project | Workspace ID |
| --- | --- | --- |
| Python | `project` | `workspace_id` |
| TypeScript | `project` | `workspaceId` |
| PHP | `project` | `workspaceId` |
| Go | `Project` | `WorkspaceID` |
| Java | `.project()` | `.workspaceId()` |
| Rust | `.project()` | `.workspace_id()` |
| C# | `GoogleCloudClientOptions.Project` | `GoogleCloudClientOptions.WorkspaceId` |
| `ant` CLI | `--google-cloud-project` | `--google-cloud-workspace-id` |

Whatever you pass when creating the client overrides the matching environment variable. A stale export in a developer's shell therefore has no effect on this Python client:

```python
from anthropic import AnthropicGoogleCloud

client = AnthropicGoogleCloud(
    project="my-project-id",
    workspace_id="wrkspc_01AbCdEf23GhIj",
)
```

Omit `workspace_id`, and the client reads `ANTHROPIC_GOOGLE_CLOUD_WORKSPACE_ID`. If that is unset too, it raises an error unless you set the base URL. No workspace ID is required for organization-level routes, user profile routes, or routes under `/v1/compliance/`.

The `ant` CLI adds two more flags, `--google-cloud-location` and `--google-cloud-base-url`. Leave the location at its default, `global`. The CLI uses the Google Cloud offering once the project, the workspace ID, or the location is set. The generic `GOOGLE_CLOUD_PROJECT` variable doesn't select it, the base URL doesn't, and combining the two doesn't. Keep the CLI current as well, since a version without support for this offering ignores the `ANTHROPIC_GOOGLE_CLOUD_*` variables.